A craft brewery's operations dashboard gets Markdown back from Claude, and a fragile converter that the developer wrote turns it into tasting sheets and distributor price lists. Tables break whenever the layout changes.

Anthropic's pre-built Agent Skills on the Claude Messages API cover this need. An Agent Skill is a package of task-specific instructions and files that Claude loads when it is relevant to the task. The pre-built skill IDs include `docx`, `xlsx`, `pptx` and `pdf`, so Office and PDF output can come straight from the request. The developer names the skill in the `container` parameter and adds the code execution tool, which is how skills run. These are the two Python arguments for a price list:

```python
container={"skills": [{"type": "anthropic", "skill_id": "xlsx", "version": "latest"}]},
tools=[{"type": "code_execution_20260521", "name": "code_execution"}],
```

The generated file is written inside the container, and the response carries a file ID for it.